Enablement of MCP tunnels in claude.ai, the feature that links private Model Context Protocol (MCP) servers to custom connectors, is controlled by Anthropic and granted to each organization separately. Nobody inside the organization has a setting for it. The Claude Enterprise plan is required, and certain compliance configurations exclude tunnels. A request to the Anthropic account team is the sole route to access. It should include the organization ID, which appears under **Organization settings > Organization and access** at `https://claude.ai/admin-settings/organization`.